**Q: As far as I know, tool permissions in Claude Managed Agents are one global on/off switch. Correct?**

That's wrong on two counts. First, there are three permission policy types: `always_allow`, `always_ask` and `auto`. The `auto` type isn't a simple binary either, because it has three outcomes, and code that reacts to it should be written with all three in mind. Second, the setting doesn't have to be global. Policies are configurable per tool, so one tool can use `always_allow` while another uses `always_ask`. Custom tools, the ones that you define yourself, are part of the picture as well: Claude Managed Agents has policies on custom tools too.